**I typed our Google Cloud project ID when linking it to Anthropic, but the portal now shows some number I never entered. Did I link the wrong project?**

Seeing a number there is expected. Anthropic's Verification Portal lists a linked Google Cloud project by its project number, not by the project ID that you entered.

The portal uses the two identifiers at different points. When you click **Link account** and select Google Cloud, it needs the project ID, and the project number is the wrong value there. After verification, the project appears under its project number. To confirm that you linked the intended project, compare the listed number with that project's number.